# Code review: a Python batch runner for browser use

This Python function answers the tool calls that `claude-sonnet-5-5` makes through the browser use tool (`browser_toolset_20260801`). `handle_browser_action` is the application's own dispatcher.

```python
def process_tool_calls(response):
    results = []
    for block in response.content:
        if block.type != "tool_use" or block.toolset_name != "browser":
            continue
        result = {"type": "tool_result", "tool_use_id": block.id}
        try:
            result["content"] = handle_browser_action(block.name, block.input)
        except Exception as err:
            result["content"] = f"Error: {err}"
            result["is_error"] = True
            results.append(result)
            break
        results.append(result)
    return results
```

**Keep the sequential loop.** A turn with several member calls is a batch action. It looks like parallel tool use, but its calls must run one after another in order.

**Add `toolset_name`.** Each result needs `"toolset_name": "browser"`, and all results go back in one `user` message.

**Replace the `break`.** Stopping at the first failure is correct, but the remaining calls still need answers, one `tool_result` per `tool_use`. Set a `failed` flag and give each later block `is_error: true` with the exact string `Not executed: an earlier action in this turn failed.` Don't reuse the halt text from a computer use executor, since the wording differs.

**Check tab-management content.** When the dispatcher handles `new_tab`, `switch_tab`, `close_tab` or `list_tabs`, it must return exactly one `browser_state` block and no text or image. Other members may return text or an image plus an optional `browser_state` block, which is useful when a key press loads a new URL.

**Skip the planned screenshot on every result.** Supported models, `claude-sonnet-5-5` included, typically close a batch with `screenshot`, `read_page` or `get_page_text`. To save a round trip, the runner can append one fresh screenshot or accessibility tree as an extra content block. It belongs on the last result that isn't from a tab-management call.